**Keeping a lasting copy of a Skill's output**

A spreadsheet, presentation or PDF produced by a Skill should be copied to local disk if it is meant to be kept, because Anthropic's servers store such files only temporarily. The Claude Skills Cookbook recommends the project's local `outputs/` directory as the destination. No separate credential is needed for the download: the key that authorizes Messages API requests is also the key for the Files API.